# Reference card: Claude Fable and Claude Mythos prices

Fable and Mythos models of the same version cost the same. All figures are USD per million tokens.

| Version | Standard input / output | Batch input / output | Cache read |
| --- | --- | --- | --- |
| Fable 5.2, Mythos 5.2 | $8 / $40 | $4 / $20 | $0.20 (0.025x) |
| Fable 5.1, Mythos 5.1 | $10 / $50 | $5 / $25 | $0.25 (0.025x) |
| Fable 5, Mythos 5 | $10 / $50 | $5 / $25 | $1 (0.1x) |

**Access.** Mythos models have limited access. An organization must be verified through one of Anthropic's verification programs, such as the Cyber Verification Program, and requests access by applying to the program that covers its use case.

**Batch column.** The Batch API handles large volumes of requests asynchronously and takes 50 percent off input tokens and 50 percent off output tokens.

**Cache read column.** A cache read retrieves prompt content that an earlier request stored. Its multiplier on base input ranges from 0.025x to 0.1x across Claude models, and versions 5.1 and 5.2 of Fable and Mythos have the lowest.

**Fast mode.** For work where speed outweighs cost, fast mode yields up to 2.5x higher output tokens per second. Fable 5.2 and Mythos 5.2 are priced at $16 input and $80 output. For comparison, Claude Opus 5.6 and 5.5 are $8 / $40, and Claude Opus 5, in research preview, is $10 / $50. These prices cover the full context window, including requests above 200k input tokens.

**Incompatible pair.** Fast mode is not available with the Batch API, so a Fable 5.2 request cannot have both the speed increase and the half-price discount.